The request ID is the value to log and include when you report a failed Claude API call to Anthropic. It originates in the `request-id` HTTP header. The Anthropic Python SDK uses that header to populate a property named `_request_id`, and every response object exposes this property, so a regular `client.messages.create(...)` result already carries the ID.

```python
message = client.messages.create(...)
print(message._request_id)
```